**Why streamed input should be one complete message (Python Agent SDK)**

If Claude needs both an instruction and its data before answering, they belong in a single yielded message rather than in separate ones. The response starts once the first message arrives, before the iterable has ended, and the read loop finishes at the `ResultMessage` closing that response. This is how Claude Code handles an async iterable passed to the Python Agent SDK's `ClaudeSDKClient.query()`, so every `query()` should be matched with one `receive_response()` loop.

```python
async def message_stream():
    data = "Temperature: 25°C, Humidity: 60%"
    yield {
        "type": "user",
        "message": {"role": "user", "content": f"Analyze this sensor data: {data}"},
    }
```